Which identity should open the bucket? A solo developer setting up a garden-center inventory assistant reaches that choice while moving through a Docker Compose install. Agents will read stock sheets that staff upload and write reorder lists, and all of those files will sit in cloud storage.

The feature is the Files API on a self-hosted Claude Managed Agents server. It's in preview, and it's off until the operator provides a file store, which here is the bucket. On Docker Compose, the bucket needs a credential of its own, passed to the server. The host's cloud role, meaning the permissions attached to the machine itself, is the wrong choice, since code in a session could take that role and reach every file.

The developer passes the server a dedicated credential, keeps the host's role out of the bucket, and gives only this deployment access to the store.